Yuki has just become tech lead of a full-stack team and wants Claude Code's project guidance arranged so that anyone can find the part they own. She wonders whether she must register each file somewhere, and whether folders per specialty are allowed.

Claude Code project rules are set up by placing markdown files in the project's `.claude/rules/` directory. Each file should address one topic and carry a descriptive name, such as `testing.md` or `api-design.md`. Every `.md` file there is discovered recursively, so placing a file is enough and subdirectories like `frontend/` or `backend/` work:

```text
your-project/
└── .claude/
    └── rules/
        ├── testing.md
        ├── frontend/
        │   └── code-style.md
        └── backend/
            └── api-design.md
```

Yuki gives each sub-team its own folder, and Claude Code finds the nested files along with the top-level one.